**Our mock server for Claude Managed Agents tests only checks `x-api-key`, and since we upgraded the Anthropic SDK it rejects everything as unauthenticated. Did the SDK stop sending the key?**

The key is probably still there, in a different header. Managed Agents endpoints accept an API key in either of two forms:

```
x-api-key: <key>
```

```
Authorization: Bearer <key>
```

SDK releases that send `anthropic-version: 2026-10-21` use the Bearer form. Inspect a request reaching your mock: if it shows that version value, read the key from `Authorization`. The sturdier fix is to make the mock accept both headers, as the real API does. Hand-written HTTP clients that send `x-api-key` remain valid and don't need to change.